**One of our consultants uses the same Claude account for another client's organization and for a personal plan. What happens there if I sign him out through our Admin API key?**

He gets signed out there too. The beta endpoint `POST /v1/organizations/users/{user_id}/sign_out` is called from your Claude Enterprise organization, but it reaches the person's whole Claude account. His sessions in the other organization end, and so do his sessions on the individual plan.

Sessions, trusted devices and push-notification registrations belong to the account, which is why they are affected everywhere. OAuth tokens, the ones held by apps such as Claude Code, are the exception: only those issued for your organization end. He keeps his seat and role with you and can sign in again right away.